The dropdown in a restaurant group's internal helper app should offer only the company's GitHub-backed plugin collections, but it also fills up with collections that individual employees made for themselves. That is the unfiltered behavior of `GET /v1/organizations/plugin_marketplaces` in Claude Enterprise's Plugins API: it returns the organization's marketplaces together with members' personal marketplaces, ordered by `created_at` with the newest first.

Two filters narrow the result. `owner_type` takes `organization` or `user`, and `source` selects by where the marketplace comes from (a marketplace's `source` is `manual`, `github`, `gitlab` or `public_git`). `limit` accepts 1 to 1,000.

```
GET /v1/organizations/plugin_marketplaces?owner_type=organization&source=github&limit=1000
```

The request needs an Enterprise Admin API key with the `read:plugins` scope. A dropdown that should be alphabetical has to sort the names itself after fetching.